Transcripts from an electric car insurer's chatbot show two habits the developer wants to put numbers on. Sometimes the Claude API assistant drifts into holiday suggestions, and sometimes it explains battery coverage without pointing to the policy page. Anthropic's car insurance support example has a metric and a target for each.

Topic adherence measures how well Claude stays on subject. The aim is for 95 percent of responses to be directly related to car insurance or to the customer's specific query. For another business, its own subject takes the place of car insurance.

Citation provision relevance tracks how often links or sources are offered and how relevant they are. The target is relevant sources in 80 percent of interactions where additional information could be beneficial. The count covers only those interactions, so the battery coverage chat belongs in it while a simple greeting does not.